A release manager named Tunde keeps a spreadsheet of every revision that his team has published for one skill on the Claude API. The spreadsheet drifts out of date whenever a colleague forgets to add a row, and he would prefer his Go dashboard to ask the API directly.

`client.Skills.Versions.List` in the Anthropic Go SDK (anthropic-sdk-go) returns the versions of a skill. Its arguments are a context, the skill ID as a string, and an `anthropic.SkillVersionListParams` value. The request that it sends is GET /v1/skills/{skill_id}/versions.

```go
// client is the SDK client and ctx is a context.Context.
var params anthropic.SkillVersionListParams
page, err := client.Skills.Versions.List(ctx, skillID, params)
if err != nil {
	return err
}
```

Tunde's code receives a `*pagination.PageCursor[anthropic.SkillVersion]` in `page`, which is a paginated result and not a plain Go slice of versions.